During a routine update of the Anthropic SDK for Python, an on-call engineer sees a failing test that sends no request and checks no output. It only compares two collections of names, and she wonders what she is supposed to fix.

She is looking at what the CLAUDE.md file of the anthropic-sdk-python repository calls a tripwire test. Such a test asserts no behaviour. It compares a hand-written list with the generated type it was derived from, and goes red when the spec, the OpenAPI description most of the SDK is generated from, changes one without the other.

The failure is meant to say what to update. A tripwire names the hand-written code to change in its assertion message or in a comment, as `test_tracks_tool_input_type_alias_is_up_to_date` does. The engineer reads that message or comment, opens the code it names, and brings the list back in line with the generated type.